The story-artifact skill in the Zebra BI plugin for Claude takes a data story, a key message and supporting messages drawn from a dataset, and turns it into one shareable Claude artifact page with its Zebra BI charts. The page contains the key message, the KPIs, one section per supporting message with its chart, and where to look next.